To display Claude's reply in a Ruby program, print the text of each text block and pass over the rest. The object returned by `client.messages.create` in the Anthropic Ruby SDK lists its content blocks under `message.content`, and an `is_a?` test filters them by class. The class to test against is `Anthropic::Models::TextBlock`. Its namespace is the plural `Models`, which differs from the singular `Anthropic::Model` used for model constants.

```ruby
message.content.each { |block| puts block.text if block.is_a?(Anthropic::Models::TextBlock) }
```